**Q: Since the Mercury plugin appears in the Claude marketplace, can I take it that Anthropic has verified its tools?**

You can't assume that. The marketplace page for the Mercury plugin, which connects a Mercury account to Claude, says: "Only use plugins from developers you trust." It gives the reason directly. Anthropic does not control which tools developers make available, and it cannot verify that those tools will work as intended or that they won't change. That applies to every tool the plugin lists, including money-movement tools such as `requestSendMoney` and `requestTransferMoney`. Use the plugin only if you trust its developer.